A finance operations analyst allocates cloud costs to teams. For every bucket the company has connected to Claude, she needs the owning cloud account and region, and her first script crashed looking for an account number on a Google bucket.

The details are in `provider_config` on the `org_external_storage_created` activity, returned by the Claude API's Compliance API at `GET /v1/compliance/activities`. That activity records a bucket the organization owns being registered as External Storage. The fields differ by provider:

| `type` | Owner field | Other fields |
|---|---|---|
| `"aws"` | `account_id`, the AWS account that owns the bucket | `bucket_name`, `region` |
| `"gcp"` | `project_number`, the Google Cloud project that holds the bucket | `bucket_name`, `region` |

Her fix is to read `account_id` for AWS entries and `project_number` for GCP entries. The `type` field is optional in both shapes, so checking which owner field exists serves as a fallback.